**I archived the Claude Code session and closed my terminal, so the share link is dead now, yes?**

No, it still works. The way to stop sharing a Claude Code cloud session or Remote Control session is to set its visibility back to **Private**. None of these actions ends the link:

- Archiving the session
- Turning off Remote Control or closing your terminal
- Leaving the organization or being removed from it, for a link that you shared as **Team**

Because of this, switch the visibility to **Private** before you move on from a session or from an organization. For the session you archived, treat the link as live for as long as its visibility is **Team** or **Public**.